Overnight, a legal discovery agent reads thousands of contracts through a search tool and builds a timeline of obligations. It runs on Claude Sonnet 5.5 through the Messages API, with context editing turned on, and nobody on the team has looked at where the clauses that the tool returns end up. The team now plans to move to Claude Opus 5.6.

Before switching, confirm that the agent saves tool results, meaning the output that its tools send back. This check applies to agents that use context editing and come from Claude Opus 5.5, Opus 5, Opus 4.8, Opus 4.7, Opus 4.6, Opus 4.5, Opus 4.1, Claude Sonnet 5.5 or Sonnet 5. An agent without context editing can skip it. Run the agent on `claude-opus-5-6` in a development environment and verify there that the retrieved clauses are saved.